Monthly spending on Claude Platform on AWS, or on Claude Models on Google Cloud (Anthropic managed), remains bound by the Start, Build and Scale spend caps, with possible platform differences in counting spend and raising the cap. Confusion can arise because the Claude Console displays **Custom tier** for all organizations on both platforms. That label should not be read as membership in the Claude API's uncapped tier, where limits are worked out with an account team and which is also named Custom.